**Q: Before I write any parsing code, I'd love to see what really comes back when Claude Sonnet 5.5 thinks and then calls a tool. Is it only the tool call?**

It can include more. In the Claude Cookbook single-tool weather example, a user asked Claude Sonnet 5.5 (`claude-sonnet-5-5`) whether to move an outdoor dinner in Paris indoors. The request used `thinking={"type": "adaptive", "display": "summarized"}` and effort `"xhigh"`. The first response had the stop reason `tool_use` and three content blocks in this order:

1. A `thinking` block with a signature, noting that it needed the Paris weather.
2. A `text` block explaining what it would check, such as rain, temperature and wind.
3. A `tool_use` block for `weather` with the input `{'location': 'Paris, France'}`.

Don't rely on a thinking block always appearing: adaptive thinking may skip thinking on easy requests at lower effort.